The owner of a print shop confirms each press booking that an agent proposes, often between customers. The shop's client takes requests strictly in sequence: show one, wait for a yes or no, run it, move on.

Two consequences follow in Claude Managed Agents (beta), where a workflow run has many agents working in separate session threads. While the owner considers one `agent.custom_tool_use` call with `evaluated_permission` `ask`, all other calls wait behind it.

The pending call can also close during that wait, for example after an interrupt or when the server archives the call's thread. A one-at-a-time client still runs the tool once the owner approves, so the press gets booked for a call that is no longer open. The server can refuse the late result, which the Python SDK raises as `anthropic.BadRequestError`, so handle that exception.